The plugins page in claude.ai's **Organization settings** is where administrators turn plugins on for members' claude.ai accounts. Claude Code's managed plugin keys, such as `enabledPlugins` and `strictKnownMarketplaces`, can't be set from that page, and no dedicated key enforces the claude.ai plugin toggles. Whatever members and the organization turn on in claude.ai reaches the Claude Code CLI as synced plugins, which come with their own controls.